Ben runs a hobby newsletter about model railways and uses Claude while drafting it. He receives a message that Anthropic took action on his account because of a copyright report, and he believes the report is mistaken. His instinct is to delete the message and complain to friends.

He should keep that message. A Claude user whose content or account Anthropic acted on as a result of a copyright report can submit an appeal or, where available, a counter-notification. The instructions for doing so are in the communications Anthropic sent about the action taken, so that is where Ben should look first. A counter-notification is not offered in every case. If Ben is uncertain whether he should appeal or submit a counter-notification, he may want to consult a lawyer.